Every time Tomás revises his newsroom's style-checking skill for Claude, his Python script registers a brand-new one with a suffix such as "final2". The list is getting cluttered, and nobody can tell which entries are revisions of the same thing.

Skills in the Anthropic Python SDK have a versions sub-resource, `client.skills.versions`, that fits this case. Calling `client.skills.versions.create(skill_id, **params)` sends `POST /v1/skills/{skill_id}/versions` and returns a `SkillVersion`. To see the versions of that skill, `client.skills.versions.list(skill_id, **params)` calls `GET /v1/skills/{skill_id}/versions` and returns `SyncPageCursor[SkillVersion]`, a page type holding versions.

```python
new_version = client.skills.versions.create(skill_id, **params)
history = client.skills.versions.list(skill_id, **list_params)
```

Both methods take the skill's ID as their first argument, followed by keyword arguments, and both are called on `client`, the SDK's client object. Tomás can keep one skill and add each revision beneath it.